# Worked Example: What a Developer Grants by Publishing to the Official MCP Registry

Priya has written a Model Context Protocol (MCP) server and distributes its package through a third-party registry. She publishes a listing to the official MCP Registry, which is currently in preview. Under the Registry's Terms of Service, each thing she contributes is treated as follows.

**The listing's metadata.** The schema name and description, URLs and identifiers are meant to be public, and they enter the public domain under CC0 1.0 Universal along with any other Registry Data she submits. Priya cannot take this back later, because the dedication is irrevocable, perpetual and worldwide. She also waives any moral rights in these contributions as far as the law permits.

**A paragraph a friend wrote.** Priya reused it in her description. By submitting, she agrees that she has the legal right to make the dedication, so she needs either the copyright or the copyright owner's permission.

**The package.** The dedication stops at Registry Data. The package that her listing points to in the third-party registry is outside it.

**Her personal data.** Published metadata may be made public, including her GitHub username, her domain name and details in the description. Others may process it: a subregistry might add her repository's star count or run automated security scanning on her code. Publishing signals her agreement to such processing and waives rights that some jurisdictions give to access, rectify, erase, restrict or object to it.

**A suggestion she sends later.** Priya is never obliged to offer feedback. If she does suggest an improvement to the Registry or to the Model Context Protocol, the operators and those they allow may use it without obligation to her.